Configuration resolution in the Claude for M365 add-in happens at load and draws on three sources. A bootstrap endpoint, which returns per-user configuration, takes precedence. Microsoft Entra ID extension attributes come second, and manifest parameters come last. Because per-user values override the manifest's defaults, a single deployed manifest can serve several teams with different settings. With Anthropic's Microsoft Entra application, the attribute layer carries only eight connection keys rather than every configuration key.